Warp's linked billing (beta), under which Anthropic bills a linked Claude Platform organization for Claude usage in Warp, allows two ways of paying: an existing Anthropic commitment or pay as you go. Two limits apply, according to Warp's Claude Marketplace listing. Some credits can't be used, and any subscription Warp charges is billed separately from the Claude usage.